**Q: I switched VPNs just as a Claude Desktop on 3P task began, and the sandbox missed our PAC file. Do I have to restart the app?**

Not if a retry succeeds. On macOS and Windows, the app downloads the sandboxed shell's copy of the PAC (proxy auto-configuration) script when the sandbox starts, and that download can fail, for example right after a VPN change. A response that isn't a PAC script, such as a sign-in page, also counts as a failure.

For the address in the OS proxy settings, the app retries for about a minute, then again when new commands start in the sandbox. Once a retry succeeds, commands that start afterward use the script with no restart. A failed download leaves in place any script the shell already has from the same address.